**The Ubersuggest Plugin for Claude: An Overview**

Ubersuggest is a plugin in the Claude marketplace, listed at claude.com/marketplace/plugins/ubersuggest-by-neil-patel. Its listing summarizes the offering as "Keyword research, competitor analysis, backlinks, site audits and AI search visibility — powered by Ubersuggest." Most of these areas belong to search engine optimization (SEO), the work of improving how a website appears in search results.

According to the listing, the plugin brings SEO research directly into Claude. A user asks a question in plain language and receives real search data from the same dataset that powers ubersuggest.com. The listing stresses that this takes no dashboards and no exports.

Getting started requires connecting an Ubersuggest account. The data available through Claude follows the limits of the user's Ubersuggest plan. The listing also states two things that the connector never does: it never deletes projects, and it never publishes anything on the user's behalf.

One of the plugin's features looks at AI assistants rather than search engine rankings. AI Search Visibility shows how a brand appears in the answers that AI assistants give, and it includes per-prompt visibility reports, which present a brand's visibility prompt by prompt. Among the plugin's tools, three carry brand-related names: `brand_config`, `brand_prompts` and `brand_visibility_overview`.